**`items.source` and its `type` in `anthropic_skills`**

`source` on each item of the `anthropic_skills` data source, in the Anthropic Terraform provider (`anthropics/anthropic`, public beta), is a nested object rather than a plain string. Its read-only `type` string says where the Skill comes from. `"custom"` means authored by the platform user and private to their workspace. `"anthropic"` means published by Anthropic, shared and read-only. `"anthropic_example"` marks an Anthropic-published sample Skill, and `"plugin"` marks a Skill resolved from an installed plugin.

```hcl
data "anthropic_skills" "all" {}

output "origins" {
  value = data.anthropic_skills.all.items[*].source.type
}
```